**Q: If AI writes code faster, review becomes the choke point. I assume Medgate's pilot made AI review mandatory for every pull request. Correct?**

Correct, for the pilot projects. Anthropic's case study on the telemedicine provider Medgate notes that when AI accelerates code generation, the development bottleneck shifts to review and testing. OWT, Medgate's consulting partner, therefore required all pull requests (PRs) in pilot projects to undergo AI-enhanced review before merging. Claude Code analyzed every PR for healthcare-specific concerns: data privacy compliance, medical device regulations, security vulnerabilities and code quality. The system caught potential issues before they reached production, ranging from data protection violations to performance problems that could affect system reliability. The case study reports a 50% improvement in code quality with these reviews.